**Q: My async tool runs a long build job, and Claude calls the wait tool while it runs. By the time I send the result, the prompt cache is gone. Can I keep it alive?**

You can in many cases. With async tools in the Claude Messages API, a wait that outlasts the cache's lifetime loses the cache. To prevent that, send the previous request again with `max_tokens: 0` before the cache expires.

"Previous request" has a specific meaning here: it is the request that Claude answered with the wait call. Resend that one with the token limit set to zero.

Some requests can't use `max_tokens: 0`. The restrictions are the ones listed for pre-warming the cache, so check that your request qualifies before building your loop around this technique.